**A rolling update keeps old pods alive until new ones are healthy, so a typo in `networkPolicy` can't take down our Claude Enterprise MCP tunnel. Correct?**

No, that protection doesn't extend to network policy. On Kubernetes, a change to the tunnel's egress policy, or to any other `networkPolicy` value, applies to the pods that are already running, and it applies immediately. It doesn't wait for new pods to come up.

A wrong egress rule therefore cuts the running pods' connections before any rollout check takes place. By the time `kubectl -n mcp-tunnel rollout status deployment/mcp-tunnel` could tell you anything, the old pods have already lost their connections. Check the egress rule or other `networkPolicy` edit carefully before you deploy it, whether you use Helm, Argo CD or `kubectl apply`.